How much history belongs in the request after a conversation changes models? All of it. Take a conversation whose first turns ran on `claude-haiku-4-5` and whose next turn goes to `claude-haiku-5-5`: the Messages API request for that next turn should still contain the full conversation in `messages`. A move in this direction keeps the reasoning from the earlier turns. Sending the whole history is the guidance for model switches, meaning any case where a router or fallback moves a conversation between models.